The maintainer of a small scheduling tool notices that her prototype asks Zoom for new credentials on every incoming call, and she wants it to ask only when needed. The `tokenCheck` middleware in the Zoom plugin's Server-to-Server OAuth with Redis example, from Anthropic's knowledge-work-plugins repository, looks in the cache first:

```javascript
let token = await redis.get('access_token');

// Redis returns null if key doesn't exist
if (!token) {
```

Redis returns null when the key doesn't exist, which is the case before the first token is cached and after the key's time to live runs out. Only then does the middleware call `getToken()`, the function that requests a token from Zoom, and cache the result with `await setToken(redis, { access_token, expires_in })`. While the key exists, the block is skipped and every request reuses the cached token.